To stop Claude from reading or writing its auto memory directory in Claude Code, you have two routes to the same switch. During a session, toggle auto memory with `/memory`, which records the result in your user settings, `~/.claude/settings.json`. Alternatively, edit any settings file by hand:

```json
{ "autoMemoryEnabled": false }
```

Both routes set `autoMemoryEnabled`, a Boolean whose default is `true`, so auto memory starts out on. The environment variable `CLAUDE_CODE_DISABLE_AUTO_MEMORY` outranks it for one session.